Streaming code has two spots to review before a project settles on version 1.x of the `anthropic` Python SDK. In the first, a parse call is given a streaming argument: a `.parse(` call passing `stream=`, which points to `messages.parse(stream=...)`. In the second, code tests an object's type to recognize a message stream, using `isinstance(` with `Stream` or `AsyncStream`. Lookalikes such as `urllib.parse` are unrelated and left unchanged.